On-demand compaction, where the Claude API offers it, is a separate request that returns a summary of a session's older turns. Sent in the background while the context still has room, it keeps every user turn free of the wait for that summary. The threshold-triggered form behaves differently: the request that crosses the token threshold writes the summary first, so that request is the one delayed.